**Q: With claude-tag-oncall, Claude only looks at an alert when someone tags it, right? We have one alert we'd rather it ignored.**

No. With the claude-tag-oncall plugin, Claude already picks up alerts that nobody asked about, so leaving it untagged won't keep it away from that alert. To have a particular alert or a whole channel left alone, go to the team's monitoring channel, the standing Slack channel where its alerts land. Ask @Claude there to "update the oncall setup" and say what should be left alone. Claude restates the exception and saves it once you confirm.